Your own model gateway can learn who created the session behind a model call from a self-hosted Claude Managed Agents server. One header value gives the creator's single sign-on subject, possibly an email address, or `server` for the server API key. Another gives the identity provider's `issuer_url`, or `cma` for that key. The gateway should remove both headers before passing the call on, and should use them for metering only, not for access decisions. The server leaves them out when it calls an inference provider's own hostname. In `inference.headers`, these sources are `creator_subject` and `creator_issuer`.